The diagram for a car-sharing app's feedback digest shows two short-lived functions. One sends the day's rider comments to Claude in a bundle and exits. The other wakes hours later and picks up the summaries. A reviewer circles the empty space between them and asks what holds the data meanwhile.

The server does. The digest uses the Message Batches API on Claude Platform, where a batch of Messages requests is processed asynchronously and the client returns later for results. That design requires server-side storage of both inputs and outputs until the batch completes and the results are retrieved.

The developer can draw a storage box in the gap and label it: request and response data, held for up to 29 days after batch creation, not eligible for zero data retention. After saving the summaries, the second function may remove the processed batch with `DELETE /v1/messages/batches/{batch_id}`.